Aisha, who manages devices at an online retailer, can see her policy sitting on a developer's laptop, yet Claude Code behaves as though different rules are in charge. She suspects the delivery failed.

Running `/status` in the Claude Code CLI can show that the policy arrived but was not chosen. Two lines name a managed source (organization-deployed settings) that reached the machine without being selected:

* `Skipped sources` means Claude Code selected a different source. This line needs v2.1.242 or later.
* `Partly applied sources` means the developer is signed in to an Enterprise Admin Console organization, and some settings from this source apply alongside the organization's. This line needs v2.1.336 or later.

When Aisha finds her source under `Skipped sources`, delivery is fine, and the `Setting sources` line names what Claude Code picked.